**Q: How do I keep from processing the same Zoom Smart Embed event twice?**

Use `event.id`. The Smart Embed Event Contract, which is part of the phone skill in the partner-built Zoom plugin for Claude, notes that this field can be used for deduplication and idempotency. Deduplication means recognizing a repeat and dropping it. Idempotency means that handling the same event again has no further effect.

In practice, an integration can remember each `event.id` it has handled and skip any event whose `event.id` it has already seen. The contract attaches this note to `event.id` specifically; its notes on `callId` and `callLogId` concern when those fields appear during a call's lifecycle.